An `advisor_tool_result` block whose `content.type` is `advisor_tool_result_error` reports that the Claude API's advisor tool (beta) could not deliver advice. The advisor tool lets the executor model, which handles the request, consult a higher-intelligence advisor model mid-generation. The `error_code` field beside the type gives the reason:

```json
{
  "type": "advisor_tool_result",
  "tool_use_id": "srvtoolu_abc123",
  "content": {
    "type": "advisor_tool_result_error",
    "error_code": "overloaded"
  }
}
```

This error is handed to the executor, which carries on with the task without further advice. The Messages API request as a whole does not fail.